Claude Managed Agents support in the Anthropic Ruby SDK grew in version 1.53.0 (2026-06-30), which added event delta streaming, agent overrides, reverse pagination, vault credential injection scoping, and webhook events for agents and deployments. Version 1.57.0, released on 2026-07-22, added three more Managed Agents features: model effort, initial session events, and threads delta streaming.